**I corrected the proxy in /etc/environment on my Linux remote, but Claude Desktop SSH sessions still use the old one. Should I wipe ~/.claude/remote/?**

No, leave that folder alone. Claude Desktop runs a helper program on the remote machine, and sessions get a proxy or CA certificate value changed outside `settings.json` once you stop that helper. Quit Desktop, then end the helper program's processes on the remote machine. These are the same steps used to remove the helper, except that you stop before the step that deletes the `~/.claude/remote/` folder.

Ending those processes interrupts your running tasks, so pick your moment. This applies to a variable changed in any such file on the Linux machine, including `~/.zshenv` and `~/.bashrc`.